**I'm new to the Claude platform's beta Environments API and I keep seeing two similar type names, `BetaPackages` and `BetaPackagesParams`. What's the difference between them?**

Both concern the software packages in an environment, from two directions. `BetaPackagesParams` is the object you use to specify which packages should be available in the environment, and giving a version for each one is optional. `BetaPackages` is the descriptive object: it represents the packages, along with their versions, that are available in that environment. Reach for `BetaPackagesParams` when you are stating what you want, and read `BetaPackages` when you want a description of what the environment has.